A desktop engineer at a publishing house saved the Microsoft 365 entry in Claude Desktop's configuration window on her own machine, yet editors say nothing has appeared on theirs. A colleague at another company only had to click save.

How the local Microsoft 365 connector for Claude Desktop on 3P reaches users depends on where it was configured. In the Enterprise Admin Console, selecting **Save changes** deploys the configuration, which explains her colleague's experience.

The in-app configuration window takes three steps. She selects **Test this connection** to verify that the server starts and lists its tools, selects **Save Changes**, and then deploys the configuration through her device-management tool. That final deployment is the step she missed. Once it is done, the connector appears on the editors' **Plugins** page under **From your organization**.